**Instructions that load in every Claude Code session**

Rules such as "always do X", notes on architecture, and project conventions need a home that Claude sees each time a session begins. In Claude Code that home is a markdown file you write yourself, named CLAUDE.md. Its contents arrive as a user message following the system prompt. When compaction summarizes the conversation, the project-root copy is kept: it is read again from disk once compaction has happened.